**Decision guide: which Sana from Workday skill applies**

Sana from Workday, a Claude marketplace plugin, ships with five skills: `workday`, `workday-onboard`, `workday-agent-dialogue`, `workday-tools-only`, and `using-workday-design`. A skill is a named set of instructions, and each description states when it applies. The `workday` skill covers questions about the user's employer, workforce, or HR. These questions sort out the other four.

**Did the user run `workday-onboard` or ask for their Workday onboard card?**
If so, `workday-onboard` applies. It builds the personal card from one agent query for the signed-in worker's details, such as name and job title. Without one of those two triggers, it is not to be invoked.

**Has Workday routing already picked an agent, with the message still unsent?**
That is the window for `workday-agent-dialogue`. Its instructions are to put related parts together in one message and to confirm an agent write with the user.

**Does the session have tools but no way to read MCP resources?**
MCP stands for Model Context Protocol. When the session lacks `ListMcpResourcesTool` or `ReadMcpResourceTool`, `workday-tools-only` applies. It names `list_workday_plugin_skills` and `get_workday_plugin_skill` as the preferred substitute.

**Will a Sana skill produce something visual?**
A snapshot page, card, or chart calls for `using-workday-design`, the shared look-and-feel for rendering Workday data as a page. It is to be loaded whenever a Sana skill produces a visual artifact of that kind.